An agent that names `claude-sonnet-5` is refused that model by a self-hosted Claude Managed Agents server on the `gateway` provider if the settings map only `claude-opus-5-6`. Every model ID that an agent can use needs its own line giving the ID your model gateway expects, with the value quoted. For a gateway that expects `us.anthropic.claude-sonnet-5`, the missing line is `claude-sonnet-5: "us.anthropic.claude-sonnet-5"`, and it belongs under `inference.gateway.model_map`.